`tenk.financials`, where `tenk` is the object returned by `filing.obj()`, is the `edgartools` entry point to a filing's XBRL financial statements; `company.get_financials()` gives the latest annual figures. Its three statement methods return tabular, pandas-friendly objects. A statement usually carries the prior period's column, and the `edgartools-sec-data` skill in anthropics/cwc-workshops says to use that column for year-over-year comparisons instead of fetching another filing.

```python
from edgar import Company

filing = Company("NVDA").get_filings(form="10-K").latest()
tenk = filing.obj()
financials = tenk.financials

income = financials.income_statement()
balance = financials.balance_sheet()
cashflow = financials.cashflow_statement()
```